The batch reminder is an experimental nudge from Anthropic's May 13, 2026 computer use guide for Opus 4.6, Sonnet 4.6, Haiku 4.5 and Claude Opus 4.7. It applies when `computer_batch` or `browser_batch`, tools that execute a list of sub-actions in one call, sit alongside the standard tools and the model is seen chaining single-action calls where a batch would be appropriate. The harness appends a short system-level nudge after the next tool result: "Remember you can use computer_batch to combine sequential actions in a single tool call when they don't depend on intermediate screenshots." It aims to pull the model back toward batching without dictating exactly when.